# Decision Guide: Which TRES Finance Report Answers the Question?

The tres-report-advisor skill, part of the TRES Finance plugin for Claude Code, matches accounting needs to TRES reports through its report catalog. The questions below map to four of those reports.

**Can the month be signed off?** Use Ledger Reconciliation and read the pass/fail result on its Summary tab. The same report validates roll-forwards, supports slippage investigation, and can go to an auditor as a full package.

**Why do on-chain and book balances differ?** Stay in Ledger Reconciliation and turn to its Historical tabs. For neighboring needs, the catalog lists Asset Roll Forward as a simpler quantity check, Cost Basis Roll Forward as the cost basis version, and Asset Balances Archives for point-in-time snapshots.

**Which entries failed to sync to the ERP (enterprise resource planning) system?** Export ERP Post-Sync and filter on status = "failed". Choose it also to reconcile a sync against the ERP or to provide an ERP audit trail.

**What price was used, and did someone change it?** Asset Fiat Values gives audit evidence of the exact pricing used. A value of "manual" in its Price Source column marks a user-overridden price. Pick this report as well to verify pricing against external sources, investigate a fiat value discrepancy, or compare prices across platforms.

**Which addresses are monitored?** Organization Wallets supplies that evidence for audit preparation. It also fits wallet registry review, compliance documentation and onboarding verification. If the follow-up question concerns balances per wallet, the related report is Asset Balances.